**From a list of organizations to a verdict per control**

To learn whether stored attestation activities agree with today's results, you narrow the data in stages. Linked organizations are listed for their `uuid`, and each gets a single call to the Security posture endpoint. Items that cannot be compared are set aside. What remains shrinks to one activity per control, the newest by `created_at`, or none. Every control then fits exactly one decision-table row, giving Match, Expected, or Look into, and you act. That is one run of the Compliance API's daily Security posture check, begun after the daily re-read finishes storing late activities.